A video-editing assistant exposes a few hundred operations, from trimming clips to colour grading. The developer wrote a keyword matcher to guess which definitions Claude needs, and it often guesses wrong.

The tool search tool (`tool_search` on `/v1/messages`) can take over that job. It is a server-side tool, which means that Anthropic runs it. On each call it searches the tool definitions in the request, in memory, and nothing is stored after the response.

In the Claude Messages API it is eligible for zero data retention, under both Legacy ZDR and the beta EFS ZDR. It is not eligible for HIPAA readiness, despite storing nothing. An organization with HIPAA readiness enabled shouldn't send protected health information (PHI) through it, and shouldn't rely on the API to block it.